**What block type do programmatic tool calls arrive as?**

I'm switching over `block.AsAny().(type)` on a Claude API response in Go. Since programmatic tool calling involves code execution, I figured calls to my tool would get some special block type, maybe `ServerToolUseBlock`. Which case should I write?

**Answer:** Write a case for `anthropic.ToolUseBlock`. With programmatic tool calling in the Anthropic Go SDK, where your tool sets `AllowedCallers` and sits beside `CodeExecutionTool20260120Param`, a call that is waiting on your tool shows up in the response as a `ToolUseBlock`.

```go
for _, block := range response.Content {
    switch block.AsAny().(type) {
    case anthropic.ToolUseBlock:
        // pending call to your tool
    }
}
```

Your reply to that call must pass the container id and use a user message made up only of `tool_result` blocks.